**Q: Does Claude Duet get its own usage allowance, or does it eat into my normal Claude plan?**

It draws on the same usage limits as the rest of Claude on your plan. Anthropic notes that Claude Duet, its proactive agent app, spends those limits differently from a typical conversation, in two ways. First, its background checks of your connected accounts, which happen every few hours, count toward the limits. Second, larger tasks need more model turns and more background work. Building a financial model and building a deck are the examples Anthropic gives of tasks on that scale.